Sometimes a plan needs closer inspection than the list of creates and updates allows: you want to see the resources that stay as they are, and the complete value of each field. `ant apply`, which syncs agents, skills and other file-declared resources with the Claude API, adds both kinds of detail to its plan when given `-v`, the short form of `--verbose`.